**I thought Claude prompt caching meant finding the right block and tagging it by hand on each request. Does the PHP SDK offer anything automatic?**

It does. Tagging a block with a `'cacheControl'` key is one way to mark content for prompt caching in the Claude API, but the Anthropic PHP SDK also accepts `cacheControl:` as a top-level named argument on `$client->messages->create(...)`, alongside `model:` and `messages:`. Used there, it automatically places the cache marker on the last cacheable block of the request, so you don't choose the block. When you want the marker on a specific block, such as the end of the `system:` array, set `'cacheControl' => ['type' => 'ephemeral']` on that block.